Two colleagues at an agricultural analytics firm have related problems. Lena's research agent drowns in old search results, and Samir's pipeline agent cannot fit all its raw sensor data into one conversation.

Anthropic covers both in its use cases for context management on the Claude Developer Platform, announced September 29, 2025. Context management pairs the memory tool, which stores files outside the context window, with context editing, which automatically clears stale tool calls and results.

For research like Lena's, memory stores the key findings while context editing removes old search results. Anthropic says this builds knowledge bases that improve performance over time. For data processing like Samir's, agents store intermediate results in memory while context editing clears the raw data, so they can handle workflows that would otherwise exceed token limits.